`clusterCIDRs`, under `egress` in `cma-values.yaml`, keeps internet-enabled sandboxes of self-hosted Claude Managed Agents away from cluster addresses such as the Kubernetes API endpoint, which usually has a public address.

```yaml
egress:
  mode: publicInternet
  clusterCIDRs:
    - 203.0.113.10/32   # the cluster's API endpoint
```

You don't need to enter `10.0.0.0/8`, `172.16.0.0/12`, `192.168.0.0/16` or `100.64.0.0/10`, which the sandboxes chart blocks itself. Add a pod, service or node range only if it falls outside those four.